A freelance developer has a hosted agent ready, with its container started and its files in place. She now has to tell it what the job is, and she expects to ask a follow-up once it finishes.

In Claude Managed Agents, a task reaches a session (one self-contained run of an agent) as an event of type `user.message`. The Anthropic Python SDK sends it with `client.beta.sessions.events.send`, ideally after the event stream is open so that no events are missed:

```python
with client.beta.sessions.events.stream(session.id) as stream:
    client.beta.sessions.events.send(
        session_id=session.id,
        events=[
            {
                "type": "user.message",
                "content": [{"type": "text", "text": "Make the failing tests pass."}],
            }
        ],
    )
    for ev in stream:
        if ev.type == "session.status_terminated":
            break
        if ev.type == "session.status_idle" and ev.stop_reason and ev.stop_reason.type == "end_turn":
            break
```

`events` is a list, and each message's `content` is a list of blocks. After the turn ends, she can send another `user.message` event to the same session for her follow-up.